If a program lists Claude Managed Agents (beta) resources and sees no more than one page's worth of items, the SDK language is worth checking. Only the Anthropic Python and TypeScript SDKs continue past the first page when the list result is iterated directly. In every other SDK that loop covers one page, and reaching the rest calls for the forward-only iterator that follows `next_page`, available through a separate method.